**Q: Numbers, please. How many Money Forward engineers use Claude Code, and how much time does it save them?**

As reported in Anthropic's case study, more than 80% of Money Forward's engineers had adopted Claude Code and over 70% used it daily. The code acceptance rate exceeded 90%, which the case study takes to mean that engineers trust Claude Code's output enough to integrate it without extensive review. Engineers reported saving on average 7 hours per week each. That time figure has a condition attached: it is self-reported and comes from an internal survey of early adopters at the Japanese financial software company.